**I'm new to running these programs. Why would a pilot be a poor preview of how AI performs once everybody is using it?**

Anthropic's article "Deploying AI from pilot to production" (September 14, 2026) argues that pilots are designed for success. The teams are handpicked, often for their enthusiasm and capability, and they work on a defined scope with clear timelines. Pilot budgets are often protected as well, with insulation from normal organizational dynamics. In Anthropic's view, these features make a pilot unrepresentative of the conditions under which AI programs run in production, which is why a good pilot result doesn't guarantee that deployment to the rest of the organization will succeed.